**Which Anthropic data protection article applies to an account**

A person who wants to know how Anthropic protects their data should first check whether they use a consumer or a commercial product. Claude for Work and the Anthropic API are commercial products, and Anthropic explains their protections separately. Someone on Claude Free, Pro or Max, including a subscriber who runs Claude Code from that account, is a consumer user. For that group, the relevant Privacy Center article is the one titled "How does Anthropic protect the personal data of Claude users?"